**Does `system.message` overwrite my agent's system prompt?**

*I was counting on swapping out the system prompt partway through a Claude Managed Agents session by sending `system.message`. That replaces the old prompt, right?*

No, it adds to it. The `system` field on the agent definition sets the top-level system prompt, and that prompt is fixed for the session's lifetime. A `system.message` event appends privileged system-level context to the session as a `role: "system"` turn, leaving the original prompt in place.

Suppose the agent's `system` field describes a coding assistant, and you later send a `system.message` asking for shorter explanations. The session's system context then holds both. Check your model first: the event requires a supported primary model, such as Claude Opus 4.8 or Claude Sonnet 5.5, and Claude Sonnet 5 is unsupported.